**Doesn't `/legal-clinic:status internal` write the assessment part for me too? I figured the whole memo to my professor came out finished.**

It doesn't write that part. The internal status summary, the version addressed to the supervising professor, includes a section called "student's assessment". The `status` skill in Anthropic's legal-clinic plugin (claude-for-legal repository) states that it does not replace that section, because the section is the student's own thinking. The draft can scaffold it but cannot write it. The assessment is where you say how the case is going and set out strengths, concerns and strategic questions, so plan to revise it yourself before the summary goes to your professor.